**If I copy `global.anthropic.claude-opus-5-6` into my Amazon Bedrock code, do requests stay in the geography I use now?**

Don't count on it. The `global` prefix on that `bedrock-runtime` ID lets AWS route your requests worldwide. Keeping Claude Opus 5.6 requests within one geography takes a different ID, one that starts with that geography's prefix. The catch is that Claude Opus 5.6 might not take the prefix you use with your current model. Look up which prefixes Claude Opus 5.6 accepts before you switch, and do not assume that your existing prefix will work when placed in front of the new model name.